# How to Prepare a First Frame for a UGC Video with QuickDesign

The QuickDesign skill, in the `quickdesign` plugin of anthropics/claude-plugins-community, composes the first frame of a UGC (user-generated content) video in the image model Nano Banana 2 before sending it to Seedance R2V, a reference-to-video model. The skill puts an edit at about 12 credits and a Seedance render at about 250–500 credits, and it says chaining a wrong first frame into R2V wastes 50× the cost.

1. **Pick the resolution.** Use `2K` for talking-head, selfie and lifestyle edits. Move to `4K` only if the video integrates a product whose engraving, label text, stitching or similar fine detail needs pixel fidelity in the Seedance render.

2. **Open with an edit verb.** Start with `Edit @Image1: add ...` or `Take @Image1 as-is and only change ...`, where `@Image1` is the first reference image. The skill warns that a compose-style opening makes Nano Banana 2 regenerate the avatar, which discards the photo's lighting, grain and lo-fi authenticity.

3. **Trim the prompt.** Leave out scene details that are visible in the reference. Remove "photo-realistic", "studio quality" and "8K", which the skill says trigger regeneration.

4. **Protect the hands.** When the subject grips a partially occluded prop, Nano Banana 2 can produce six-finger grips, severed wrists, floating hands or props passing through fingers. Add contact verbs such as "palm wrapped around the heel, fingers gripping the toe", and include an anatomy guard, a clause that specifies correct fingers, hands and wrists. If a single-hand grip keeps failing, switch to a two-hand pose.

5. **Retry hand faults quietly.** The skill has Claude run 1–2 silent regenerations before paging the user, on the grounds that about 12 credits is cheap compared with the user's attention.